**Q: We use `claude-opus-5-6` for computer use, and I read it's trained against injections. Can a picture on screen really still hijack it?**

Treat it as possible. Prompt injection means that commands found in content get followed even when they conflict with your own. With the computer use tool, instructions placed on a webpage or contained in an image might override your instructions or lead Claude into mistakes. That warning covers computer use as a whole, so apply it to `claude-opus-5-6` too.

You read correctly that Anthropic has trained the model to resist these injections. Resistance doesn't remove the risk, so keep Claude isolated from sensitive data and sensitive actions while it operates the desktop.